**Adding people is one permission, changing roles is another**

Someone in a Claude Team or Enterprise organization might be able to invite a new member, cancel an invitation and remove a member, but be unable to change anyone's role or to add or remove an Admin or Owner. Among the built-in roles, that combination describes the Admin. The further actions need an Owner or the Primary Owner, who can also handle ordinary invitations and removals.